**The Policy tab**

The Policy tab of Plugins & skills, in Claude Organization settings on Team and Enterprise plans, holds the switches for what members can do themselves: create and add their own plugins and skills, share them with each other, and publish them to the organization. Two more switches are here. Skill and plugin security scanning turns on the scan whose result the Inventory tab shows, and another switch turns plugins and skills off for everyone.